One strange answer caught Amara's eye, and she spent the afternoon adding special instructions to fix it. Her museum audio-guide prompt, which runs with Claude on Google Cloud's Vertex AI, now handles that exhibit well, yet its overall test score has barely moved.

Claude Academy's course Claude with Google Cloud's Vertex AI describes a better way to read a prompt evaluation report, the document that shows how each test case performed. Use its detailed feedback to identify the specific areas where the prompt needs improvement, and look for patterns across multiple test cases. The aim is to understand systematic issues rather than one-off problems. Amara reads the feedback for all her low-scoring cases together. If many of them share a complaint, such as a missing date for the object, that shared gap is what she addresses in her next edit.